**Checking why a repository is absent when you connected with your `gh` token**

For Claude Code cloud sessions connected through the GitHub CLI (`gh`), the reachable repositories are the ones the `gh` token can access. So when one fails to appear, test the login from your shell:

```bash
gh repo view OWNER/REPO
```

A second thing to consider is whether you changed `gh` accounts after connecting. In that case, repeat the command that made the connection inside the Claude Code CLI, which is `/web-setup`.